Time balances, leave policies, time off records, holidays and work calendars account for seven tool names in Remote's Claude marketplace listing. Balances and policies have `get_employee_time_balance` and `get_timeoff_leave_policies_summary`. Time off itself has `list_employee_timeoffs`, `get_employee_timeoff` and `list_paid_timeoff_days`. Holidays and the work calendar have `list_employee_holidays` and `get_work_calendar`. The connector that provides this set is Remote MCP, which links AI tools to Remote's employment infrastructure.